**`OTEL_EXPORTER_OTLP_*` variables in Claude Code managed settings**

The `OTEL_EXPORTER_OTLP_*` environment variables configure Claude Code's OpenTelemetry (OTLP) export, including its endpoint, protocol and credentials. An administrator can place them in managed settings, the configuration that applies to all users. On Claude Code v2.1.217 or later, doing so makes Claude Code remove any conflicting variables that a developer set. The removal happens at startup, and a warning about it is written to the debug log. Which variables are removed depends on which one the administrator set. Sessions that export to the Enterprise Admin Console's collector aren't governed by these locking rules.